**Q: I heard a revenue executive built her own lead-handling tool in Claude Cowork. What does it do when a lead arrives?**

That is the lead processor plugin built by Elli Rader, Chief Revenue Officer of Blank Metal. When a new lead comes in, the plugin does four things: it scores a fit rating, creates the deal in HubSpot, pulls contact info and posts a summary to Slack. Rader told Anthropic that it does not operate in isolation. It draws on all of the firm's plugins and custom-built skills at once, which gives a complete picture of how well a potential client aligns with what Blank Metal offers, without anyone piecing that picture together manually.